**We're evaluating `claude-fable-5-2` and `claude-mythos-preview` for an agent. Will the SDK tool runner accept those, and what else beyond the Claude 4 generation?**

Both are supported. The tool runner is the beta feature in Anthropic's SDKs that runs tools when Claude calls them, and outside the 4 generation it works with these models:

- **Fable:** `claude-fable-5`, `claude-fable-5-1`, `claude-fable-5-2`
- **Mythos:** `claude-mythos-5`, `claude-mythos-5-1`, `claude-mythos-5-2`, `claude-mythos-preview`
- **Opus:** `claude-opus-5`, `claude-opus-5-5`, `claude-opus-5-6`
- **Sonnet:** `claude-sonnet-5`, `claude-sonnet-5-5`, `claude-sonnet-5-6`
- **Haiku:** `claude-haiku-5-5`

Several Claude 4-generation models are supported too, among them `claude-opus-4-8`, `claude-sonnet-4-6` and `claude-haiku-4-5-20251001`. Pass the ID you choose as the `model` parameter when you create the runner.